Setting `output_config.effort` higher is one of two ways to fill a test capture with thinking blocks when checking an application against preserved thinking on the Claude API. On Claude Fable 5.2 the value to use is `"max"`:

```json
{"output_config": {"effort": "max"}}
```

The other way is to drive the conversations with tasks that need reasoning. Both apply to a capture made specifically to test the harness, the code that builds requests, and everything else stays as production sends it.